**Effort sweep and prompt review for Claude Fable 5.2**

An effort sweep compares levels of the Claude API's effort parameter, which controls how deeply the model thinks. When migrating from Claude Fable 5.1 to Claude Fable 5.2, re-run that sweep on your own evals and re-baseline cost and latency. The migration also includes a review of what you carry over: system prompts, skills, and other instructions designed for earlier models. Claude Fable 5.2 supports all five effort levels, with `high` as the default.